**Q: `/steward` says "Claude Code found no open" merge request, but mine is definitely open on GitLab. It targets `develop`. Is this a bug?**

Being open isn't enough. On GitLab, Bitbucket, or Azure DevOps, your branch needs exactly one open merge request or pull request, opened by the account of your saved token and not from a fork.

If yours goes into a branch other than the one that the message names, as with your `develop` target, type these two commands in Claude Code, in order:

```
/ship stop
/steward origin/develop
```

The general form is `/steward origin/<branch>`. If a different target isn't the cause, either open a merge request into the branch that the message names, or close the extra ones so that only one remains.